**I assumed I could just edit the invoice email for Claude Team in settings, but our bookkeeper still isn't getting anything. How do I add her?**

That change goes through Anthropic's Support team. Contact Support to request a different billing email address for your Claude Team plan, or to add more addresses alongside the current one. An organization Owner must authorize any such change. Since you're adding an extra invoice recipient, the account Owner also has to be copied on the request. After the request is approved, all future invoices are sent to the new address or addresses, so your bookkeeper will start receiving them from that point on.